Keeping track of market events through Claude, whether earnings calendars, IPO (initial public offering) calendars, dividends, splits or market movers, is possible with a connector from the Claude marketplace. The same connector helps narrow down instruments, which can be searched and filtered by country, by type or by exchange. Both abilities appear in the listing for Twelve Data, a financial market data connector.